A pull request at a knitting-pattern startup adds a weekly cron job that prunes Docker volumes, since the server keeps running low on space. The same machine hosts the agents that resize patterns for customers.

The reviewer should reject the change. On a Docker Compose install of self-hosted Claude Managed Agents, sessions keep their files in Docker volumes, and pruning can delete the files of sessions that are still live.

The safe tool is `cma-clean-workspaces`, which removes the volumes of sessions that are archived or past the idle limit. After copying needed files and archiving finished sessions from the API client, run it where `docker-compose.yml` is:

```bash
docker compose exec sandbox cma-clean-workspaces now
```

The deletion is permanent. A stack with a custom project name needs `COMPOSE_PROJECT_NAME` exported first.